Pricing for the Claude Code Analytics API is simple: Claude Console organizations on the Claude API pay nothing to use it. The API, which reports daily Claude Code productivity metrics for each user, does come with a prerequisite. The organization needs access to the Admin API, and an organization admin creates the Console Admin API key used for the calls.